"Always ask" is a permission setting for a single connector tool in Claude, meant for tools you want to approve yourself, such as one that sends email. Claude is built to ask before each use of a tool marked this way, in chat and in Claude Cowork, and in all three approval modes: Manual, Auto and Skip. Support in Dispatch and research is not yet complete. The setting is rolling out gradually on Pro, Max, Ultra, Team and Enterprise plans. On Team and Enterprise, your organization's settings take priority, so you may not see it.